**An existing tunnel's page as the starting point for another install**

The page of an existing Claude Enterprise MCP tunnel in claude.ai is where the Owner begins when the engineer plans a further install of that tunnel. Opening it replaces the **Create tunnel** step. From there, the Owner creates a fresh connect token, the credential that tunnel clients connect with, and gives it a name that refers to the new install.